**Decision guide: write a Claude skill by hand or record it?**

A custom skill teaches Claude a workflow or body of knowledge. You can write one yourself, or you can record yourself doing the task and review the skill that Claude proposes from the video of your screen, clicks, typing, and voice.

**Is the task a good candidate?** Either route works best for a specific, repeatable task. Strong skills stay with one workflow instead of trying to cover everything, give Claude clear instructions to follow, state when they should be used, and include examples where those help.

**Which route does your setup allow?** Skills in general are available on Free, Pro, Max, Ultra, Team, and Enterprise, provided that code execution is enabled. Recording has narrower availability.

| Your setup | Route |
|---|---|
| Pro, Max, Ultra, or Team plan, using Cowork in Claude for Mac | Record or write |
| Free or Enterprise plan | Write; recording isn't offered |
| Windows | Write; recording isn't offered |
| Chat | Write; recording isn't offered |
| Claude Code | Skills are in beta; write |
| API with the code execution tool | Skills are in beta for all such users; write |

**Does a recorded skill have extra limits?** It does not. Once you save it, the skill joins your skills list and behaves like any other. Editing, sharing, and deleting all follow the same terms, so you can record a first version in Cowork and refine it by editing later.

When recording, remember that everything on the screen and everything you say is captured, so passwords, secrets, and private conversations should stay out of the session.